The URL shown for an Anthropic OpenTelemetry destination may lack the `/v1/traces` path, because the registered value is a base URL and the API appends the path for each signal at delivery time. That appending is skipped if `traces.endpoint_url` has been set on the destination. The base URL of the OTLP/HTTP endpoint appears, unchanged from registration, in the `endpoint_url` attribute of the `anthropic_telemetry_destination` data source in Anthropic's Terraform provider.